**Q: We collect Claude Code telemetry through OpenTelemetry. After an update, the set of MCP servers showing up by name seems different. What decides which ones get named?**

As of Claude Code 2.1.323, the current connector directory decides it. That release changed which MCP servers are reported by name in OpenTelemetry exports so that the list follows the current connector directory. If the servers named in your exports differ from what you saw on an earlier version, this change is a likely explanation. It concerns which servers appear by name in the exported data.